Devon, a student, shuts his laptop lid while Claude Code is explaining a sorting bug. When he opens it again, half an answer is on screen along with `Your computer went to sleep mid-response`. He searches for network fixes and finds the message is filed elsewhere.

Claude Code's error reference classes messages about a response interrupted partway as server errors. Examples are:

- `Server error mid-response. The response above may be incomplete.`
- `Connection lost mid-response`
- `Your computer went to sleep mid-response`
- `Response stalled mid-stream`
- `Part of the response never arrived`
- `The response stream was malformed`

Devon should look under Server errors for recovery, even when the wording mentions a connection or sleep. Similar messages ending in `before a response was produced` are listed under Automatic retries, so the exact ending matters.